When a web or shell tool call is about to send your account email address over the network, Claude Code, Anthropic's agentic coding tool, asks you first; this check arrived in version 2.1.317. A new cloud scheduled task can also end up with connectors that were never requested, and the same release covers that case too: `/schedule` now warns about the unrequested connectors and describes how to take them off.